**Q: Our support team can approve agent actions from an admin tool, while end users see a prompt in the web app. If support clicks allow first, will the user's prompt hang around waiting? We use the Managed Agents reference loop in TypeScript.**

It won't. In Anthropic's reference custom tool loop for Claude Managed Agents (`client.beta.sessions`), approvals arrive as `user.tool_confirmation` events, and the first one processed for a call is the decision, whichever client sent it. When that event carries `result: "allow"`, the loop ends any approval prompt still open for the call. The prompt lives in `approvedByUser(name, input, signal)`, a function you write. It receives an `AbortSignal` and should stop when the signal aborts, so write your web app's prompt to close at that point.